**`effort` and `thinking`: one certain loss, one model-specific**

`effort` and `thinking`, when changed at the top level of a Claude API request, have two effects on the prompt cache. The certain one is that the messages cache is invalidated, whatever the model. The other varies by model: where the thinking configuration is rendered ahead of tools and system, those two caches are invalidated as well. The recommended practice is to pin both settings per route and avoid varying them from one request to the next.